# Questions and Answers: Who Is Responsible When Minors Use a Product Built on Anthropic's API?

**Which organizations do Anthropic's guidelines on minors cover?**
They cover organizations that provide minors with the ability to interact directly with products incorporating Anthropic's API or APIs. Such an organization should implement safeguards under three headings: additional technical measures, regulatory compliance and disclosure requirements.

**Why is there separate guidance for children?**
Anthropic recognizes that children have vulnerabilities and needs in digital spaces that are unique to them. The safeguards are intended to mitigate risks and make the digital environment safer.

**Does Anthropic or the organization handle compliance with children's privacy law?**
The organization does. Complying with every applicable child safety and data privacy regulation is its responsibility. The Children's Online Privacy Protection Act, known as COPPA, is a United States example. Incorporating Anthropic's API into a product does not move that duty elsewhere.

**Does Anthropic check whether the safeguards are in place?**
Yes. Anthropic audits organizations periodically for compliance with the safeguards.

**What can follow from an audit?**
Where an organization has a high violation rate and has not implemented the safety recommendations, Anthropic may ask it to implement them.

**How do the roles divide overall?**
Anthropic sets out the safeguards, audits compliance from time to time, and may request that recommendations be implemented. The organization serving minors puts the safeguards into its product and meets the child safety and data privacy regulations that apply to it.